**Q: I've restored the database for self-hosted Claude Managed Agents on Docker Compose and need to re-pause agents. What do I bring up, and are there environment gotchas?**

Start the `cma-server` service, not the whole stack. If you use `docker-compose.scale.yml`, also start its load balancer, `lb`.

Three environment details matter:

- If you replaced the server API key, set `CMA_SERVER__API_KEY` to the new key beforehand, in the `.env` file of the release you're starting. Skip this and the old key works again.
- Use a terminal where `ANTHROPIC_API_KEY`, `ANTHROPIC_AUTH_TOKEN`, and `ANTHROPIC_BASE_URL` aren't set, because Compose passes them to `cma-server`.
- If you exported `COMPOSE_FILE` for the stack, export it in that terminal as well.